**Worked example: a consultant prepares for a client meeting with Claude for Outlook on a Mac**

Dana is a consultant who tracks several client threads, one of the email-driven roles that Claude for Outlook was built for, along with private equity and investment banking associates handling deal flow and in-house legal teams negotiating with counterparties. The add-in brings Claude into her Outlook inbox and calendar.

Her Mac qualifies because Outlook on Mac needs a Microsoft 365 subscription and macOS 13.3 or later, and she has both. On an earlier macOS version she would use Outlook on the web in a current browser. The add-in also runs in new and classic Outlook on Windows with a Microsoft 365 subscription.

She opens the View menu and sets the Reading Pane to Below; Right would also work, and Microsoft states that add-ins are unavailable otherwise. After selecting a message she sees no Claude button on the toolbar, so she selects the toolbar's ellipsis button and finds Claude there.

Her first request concerns a long client thread. Claude summarizes it into decisions made, open items, and who owes what, with per-email citations. The thread carries a proposal in `.docx` format and a budget in `.xlsx` format, and Claude reads both inline without Dana opening them.

Next she asks to be prepared for her next meeting and receives a one-page brief drawn from recent threads and attached documents. For a follow-up session, Claude finds meeting times across the attendees and drafts the invite into Outlook's native appointment form.